Plan usage limits come into play from the moment typing begins when a Claude user requests a change within an artifact. Anthropic's Claude changelog entry of November 30, 2026 says: "Requests use your plan's usage limits as soon as you start typing." The statement describes the beta titled "Ask Claude from inside an artifact," which was then rolling out to some Pro, Max, and Ultra accounts.